A portfolio manager wants two competing protocols weighed against each other before a committee meeting. His question has several parts: how the two differ in their market figures, what has been written about each, and how the wider market looks around them.

Within the Blockworks plugin for Claude, the crypto-analyst agent is built for that kind of request. It is a crypto research analyst that answers multi-part questions about assets, protocols and markets, and it draws on both Blockworks documents and Blockworks datasets. Comparisons and deep dives are among its intended uses. His request is a comparison with several parts, touching on figures as well as written material, so crypto-analyst is the component of the plugin that matches it.